A junior developer wants a starting script for generating a valuation slide without opening PowerPoint. The pptx-author skill in Anthropic's financial-services repository, written for headless agent runs, shows this `python-pptx` pattern:

```python
from pptx import Presentation
from pptx.util import Inches, Pt

prs = Presentation("./templates/firm-template.pptx")  # if a template is provided
# or: prs = Presentation()

slide = prs.slides.add_slide(prs.slide_layouts[5])    # title-only
slide.shapes.title.text = "Valuation Summary"
# ... add tables / charts / text boxes ...

prs.save("./out/pitch-<target>.pptx")
```

The script opens the firm template when one is provided and calls `Presentation()` otherwise. The call `prs.slides.add_slide(prs.slide_layouts[5])` adds a title-only slide, and assigning to `slide.shapes.title.text` sets its heading. Tables, charts and text boxes come next. Finally, `prs.save(...)` writes the deck to a path under `./out/`, the folder where the skill requires decks to go.